**Editing video and podcasts from Claude**

Someone who wants to direct video or podcast editing from Claude can find a plugin for it in the Claude marketplace. Its listing presents it as an editor for both video and podcasts, steered by describing the desired result to Claude. The plugin is Descript, and its marketplace page is claude.com/marketplace/plugins/descript-descriptinc.